**Where to see whether thinking survived a cloud-platform request**

To learn whether a request through Google Cloud, Microsoft Foundry, Amazon Bedrock or Claude Platform on AWS kept its earlier reasoning on Claude Mythos 5.2 or another Claude model with preserved thinking, read the response, because the outcome shows up nowhere else. A successful 200 may arrive without the header that explains a mismatch between a thinking block and the edited history, since each platform decides whether to pass it along. That header is the preserved-thinking check's diagnosis header.